Dana maintains an internal directory that matches Claude groups to cost centers. She has been matching on display names such as "Engineering Team" and had set aside an integer column in case a proper identifier turned up.

One exists, but it is text. Every group returned by the Claude API's List Compliance Groups endpoint, `GET /v1/compliance/groups`, has an `id` field, the group identifier. It is a string described as a tagged ID, and the documented example begins with `rbac_group_`:

```json
{
  "id": "rbac_group_012rppKaSVsmTo6NqRDXQXNF",
  "name": "Engineering Team"
}
```

The snippet shows two of the group's fields. Dana should change her column to a string type and store the whole `id` value, leading tag included, next to the separate `name` field.